A developer runs a contract-review assistant for a small property management firm. She wants to control how hard the model works on each lease, and so far she has only added "think carefully" to the system prompt.

Claude Managed Agents (beta) has a setting for this on the agent, the reusable, versioned configuration that her sessions run from. The setting is `effort`, and it lives inside `model`, so `model` has to be passed as an object instead of a plain ID string:

```json
{"id": "claude-opus-5-6", "effort": "high"}
```

Five level strings are accepted: `low`, `medium`, `high`, `xhigh` and `max`. The field also takes an object form such as `{"type": "high"}`. In the Python SDK:

```python
agent = client.beta.agents.create(
    name="Lease Reviewer",
    model={"id": "claude-opus-5-6", "effort": "high"},
    system="You review residential leases.",
)
```